**Dos and don'ts for code that wraps a self-hosted worker**

These rules cover your own code and scripts around a Claude Managed Agents (beta) self-hosted worker, in any SDK language.

**Do cancel `EnvironmentWorker` yourself.** The SDK class sets up no signal handlers. When the worker is a separate process, cancel it from a handler for SIGTERM and SIGINT.

**Don't seize a webhook server's signals.** A worker embedded in such a server is canceled from the server's shutdown hook.

**Do pass along the work item's `secret`** (C# and Go: `Secret`). If it fails to arrive, the work item fails with `the work item carried no sessions token`, or `ErrSessionMemoryNoToken` in Go. That line can also mean that memory stores on self-hosted sandboxes aren't enabled for your organization. If polling and session handling share one process and it still appears, contact support.

**Do send `Anthropic-Worker-ID` from a hand-written poller.** The `workers_polling` queue statistic counts only workers that include it. A count stuck at 0 also warrants checking `ANTHROPIC_ENVIRONMENT_KEY` and `ANTHROPIC_ENVIRONMENT_ID` on the host of any worker using an environment key.

**Don't rely on shutdown to delete memories.** Cancellation uploads new and changed files and removes the store directories, without sending deletions. A memory that the agent deleted remains unless a prior sync removed it from the store.

**Don't delete a directory the moment `something already exists at the memory store's path` is logged.** It may be in use or left over. If a worker still runs a session there, that worker cleans it up on finishing. Otherwise remove the named directory, knowing that its unsynced edits go with it.